For custom layouts and React, Vue or Angular apps, the Component View skill of the partner-built Zoom plugin for Claude recommends an approach that places the meeting UI inside a container element of the developer's choosing. Calls return Promises, so code uses async/await. Listeners are added with `on()` and removed with `off()`. The approach is Zoom Meeting SDK Web Component View, and its API object is an instance created this way:

```javascript
import ZoomMtgEmbedded from '@zoom/meetingsdk/embedded';

const client = ZoomMtgEmbedded.createClient();
```